**Turning off the weekly digest and bringing it back**

A team that no longer needs its recurring status post can end it by telling Claude which one to stop. Every member of the channel is able to do this, not only the person who started it. If the team wants the post back at some later point, one message recreates it. Both actions apply to routines in Claude Tag, the scheduled tasks that Claude runs after being added to a channel as @Claude.